A surf-report app has two outcomes for user posts, publish or delete, and its developer wants a middle lane where a person takes a look.

Risk-level moderation with the Claude API provides one. Anthropic's Python example `assess_risk_level` builds a prompt from the message, the unsafe categories (the prohibited kinds of content) and instructions for evaluating risk on a scale of 0 (no risk), 1 (low), 2 (medium) and 3 (high). The prompt asks `claude-haiku-4-5-20251001` for a JSON object holding the level, the violated categories and an optional explanation. After `json.loads` parses the reply into `assessment`, the function reads:

```python
risk_level = assessment["risk_level"]
violated_categories = assessment["categories"]
explanation = assessment.get("explanation")
```

The level can feed a larger system that filters content automatically or flags comments for human review. The surf app might block level 3 posts and queue level 2 posts for a moderator.